**Am I right that the prospecting feature in the Humantic AI plugin for Claude gives a short weekly list with a reason next to each name?**

You are. The `prospecting` skill in the Humantic AI plugin builds a short, ranked list of accounts and people to work this week. Its description in the Claude marketplace says that a specific reason to reach out is attached to every name on that list. The skill is meant for when a seller says something like "who should I prospect this week". Humantic AI, Inc. makes the plugin, and `prospecting` is one of its seven sales skills.